**Describing a task when no grader is available**

Code ported from Anthropic's hosted service to a self-hosted Claude Managed Agents server should describe each task as an ordinary `user.message` event, even where the original asked a grader to check the work against a rubric. The self-hosted server has no such grading. Leaving the old event in place produces a `400` error. The event to remove is `user.define_outcome`, which belongs to the outcomes feature.